**Which connector type to start with in Claude**

When there is no particular reason to run a connection locally, the usual pick is the type that follows a user to every place Claude is available, whether that is the web, a phone, Cowork, Claude Desktop or Claude Code. That type is the remote connector, which connects through the web. Most connectors for Claude are of this kind, and it is the default over the desktop extension.